**Can the plugin list be narrowed to one marketplace and a date range at once? And what happens if I mistype the marketplace ID?**

Yes, filters on `GET /v1/organizations/plugins` in the Plugins API (Claude Enterprise organizations only) combine with AND. Pass `marketplace_id` together with any of `created_at[gte]`, `created_at[gt]`, `created_at[lte]`, or `created_at[lt]`, which take RFC 3339 timestamps. Two more filters exist. `owner_type` accepts `organization` or `user`. `owner_user_id` takes an ID prefixed `user_` and finds a member's plugins, including after that member leaves the organization.

Watch the typo case: a `marketplace_id` or `owner_user_id` that matches nothing in your organization returns an empty page, not an error. Zero results can therefore mean a wrong ID rather than an empty marketplace.